Reading Anthropic Go SDK spans directly in the console requires an OpenTelemetry exporter, which is the piece that writes spans out. Its constructor can fail, so it returns an error next to the exporter and the program tests that error first. The constructor is `stdouttrace.New`, given `stdouttrace.WithPrettyPrint()` as its argument:

```go
exporter, err := stdouttrace.New(stdouttrace.WithPrettyPrint())
if err != nil {
    panic(err)
}
```

Both names become available by importing `go.opentelemetry.io/otel/exporters/stdout/stdouttrace`.